At the end of a workshop, Lucía has a test session, an agent, and an environment left over from trying Claude Managed Agents in a Python notebook. She wants them tidied away before the next cohort arrives.

The Claude Python SDK has an archive call for each of the three resources, under the `client.beta` namespace:

```python
client.beta.sessions.archive(session.id, betas=BETAS)
client.beta.agents.archive(agent.id, betas=BETAS)
client.beta.environments.archive(environment.id, betas=BETAS)
```

Here `session`, `agent`, and `environment` are the objects she created earlier, and `BETAS` is the variable her notebook passes as the `betas` argument.

Archiving is permanent. If Lucía plans to run the same agent in the same environment for the next cohort, she should skip archiving those two and keep them for reuse.